Family trees exported from a genealogy app can run to enormous text files, and the developer wanted a cap on how much of one Claude sees at a time. The text editor tool on the Claude API, which lets Claude view and edit files, has an optional setting for that: `max_characters` controls truncation when large files are viewed.

It goes in the tool definition of a Messages API request. The application does the cutting: when it runs a `view` command (Claude's request to read a path), it shortens the contents to the configured length before returning them. In Python:

```python
tool = {
    "type": "text_editor_20250728",
    "name": "str_replace_based_edit_tool",
    "max_characters": 10000,
}

def view_file(path):
    with open(path) as f:
        return f.read()[:tool["max_characters"]]
```

One version limit applies: `max_characters` works only with `text_editor_20250728` or a later version of the tool.